**`served_version_pinned` only moves one way**

`served_version_pinned` goes to `true` on an organization-owned Claude Enterprise plugin and stays there, since no plugin can be unpinned. Three events set it: a version chosen with the Plugins API call `POST /v1/organizations/plugins/{plugin_id}`, a version chosen by an administrator in claude.ai, and a publish into the plugin, by a member or an administrator, that goes through. The pinned version can still change. Repeating any of the three pins the plugin again, either to the version it already has or to a different one.